**Update Project Tags and classic project IDs**

Update Project Tags, the Claude Admin API method that sets or removes a project's tags, writes to the project identified by `claude_project_id`. For an upgraded project, the choice of ID matters. A tag set with the upgraded project's classic ID stays on the classic project and doesn't reach the upgraded project. The method is part of the project tags beta for eligible Claude Enterprise organizations.